In a university computer lab, Claude Desktop often sits as the front window on machines nobody has touched for hours. The lab administrator, Farid, sees downloaded updates linger until the forced deadline and wants them applied sooner.

The managed-configuration key `autoUpdaterIdleRestartHours` ("Auto-update hold while Claude is in front", integer 1–72, since version 18.57950.0) sets how many hours after download a Claude window in front can hold back an update on an idle device. Idle means 10 minutes without input. Unset, the hold lasts until the update force-installs.

A value of 1 means the update goes ahead once the device is idle, and 8 means after about 7 hours. A number above `autoUpdaterEnforcementHours`, the key that sets when a downloaded update force-installs, has no effect, so Farid keeps his value at or below it.